Most tokens come from the faster, lower-cost model, and planning input comes from the higher-intelligence one: that is the split a Claude API request can set up between two models. The first role is the executor, named in the request's top-level `model`. The second is the advisor, which is consulted mid-generation and must be at least as capable as the executor. The feature behind this arrangement is the advisor tool, a beta server-side tool declared with type `advisor_20260301` and name `advisor`.